**Q: Writing a parser for the org API key list. Is the body a bare JSON array?**

No. The Claude API's List API Keys endpoint, `GET /v1/organizations/api_keys`, returns a JSON object with four top-level fields, and the array sits inside one of them:

- `data`: an array of APIKey objects, one per key on the page.
- `first_id`: a string or null, holding the first ID in `data`.
- `last_id`: a string or null, holding the last ID in `data`.
- `has_more`: a boolean that indicates whether more results exist in the requested page direction.

Type `first_id` and `last_id` as nullable in your parser, since either may be null. `has_more` is defined as a plain boolean.